**MCP integration in Anthropic's Legal Productivity Plugin**

The Legal Productivity Plugin from Anthropic connects to a team's tools through MCP (Model Context Protocol) servers. Its categories include these four:

| Category | Examples | Purpose |
|---|---|---|
| Chat | Slack, Teams | Team requests, notifications, triage |
| Cloud storage | Box, Egnyte | Playbooks, templates, precedents |
| Office suite | Microsoft 365 | Email, calendar, documents |
| Project tracker | Atlassian (Jira/Confluence) | Matter tracking, tasks |

The full list of supported integrations is in the plugin's CONNECTORS.md file, and it includes CLM (contract lifecycle management), CRM (customer relationship management) and e-signature.